**Q: I've already set up another claude-for-legal plugin and answered a pile of questions about my company. I'm hoping privacy-legal can reuse those answers. Can it?**

It can. The plugins in Anthropic's claude-for-legal repository share a company profile at `~/.claude/plugins/config/claude-for-legal/company-profile.md`. When that file exists, the privacy-legal cold-start interview reads it and shows a one-line confirmation of who you are and where you work, and you can say "update" to change it. Once you confirm, the company questions are skipped and the plugin-specific ones begin. When the file doesn't exist, the interview asks the company questions and writes the profile using the template at `references/company-profile-template.md` in the plugin root, so that the other legal plugins can skip them.